Jonas taps his trackpad every few minutes during long jobs, because whenever his laptop dozes off, the work Claude is doing in his local folder pauses.

The Claude desktop app has a setting that replaces the habit. In Projects in Claude Code, a public beta on Pro, Max, Ultra, Team, and Enterprise plans, a task's thread that runs on your computer through Remote Control runs only while the computer is awake, and pauses while it sleeps.

Jonas opens **Settings > Code** or **Settings > Claude Code** in the desktop app and sets the **Keep computer awake for Claude Code** dropdown to **While Remote Control is on**. That keeps the computer from sleeping on its own. It doesn't remove the other condition: a local thread still stops if the desktop app or `claude remote-control` quits.